**Preventing task wording from drifting between worksheets**

Reworded tasks drift apart in revision. That is the reason Anthropic's `k12-lesson-differentiation` skill gives for keeping a task's wording in a single place. A teacher plan and three tier worksheets are all described in one file, `differentiation.json`, and they must match word for word. No tier worksheet may carry a retyped, paraphrased or divided copy of a task in blocks of its own. Each one references the registered text in `shared` through a block of type `from_shared`, shaped `{type: from_shared, key, label?}`.